Creating agents, configuring containers and running sessions through the Claude API became possible in beta on April 8, 2026. A team that wanted Claude to work autonomously got a harness that was fully managed, with a secure sandbox, tools already built in and server-sent event streaming. Anthropic named this offering Claude Managed Agents. At launch there was one condition for all of its endpoints, without exception: the request had to carry the `managed-agents-2026-04-01` beta header.